Omar's language tutoring site, written in Python, asks Claude for long explanations of grammar. Students stare at a spinner until the whole answer arrives. As a workaround he faked a typing effect afterward, which only makes them wait longer.

Streaming with the `anthropic` Python library solves the actual problem, since the text can be handled as it comes in. According to the evaluation data in the Claude Cookbook guide "Retrieval augmented generation" (July 2, 2024), a Claude response is streamed by calling the `client.messages.stream()` method and iterating over the `stream.text_stream` attribute. With `stream` obtained from `client.messages.stream()`, the loop looks like this:

```python
for text in stream.text_stream:
    print(text)
```

Omar can replace the `print` call with the code that sends each piece of text to the student's page, then delete his fake typing effect.